**Q: Say I spend time walking Claude through where our nonprofit stores everything. I answer its questions, I connect what it needs. What happens to all that information afterward?**

In the Claude Academy tutorial "Claude for nonprofits in action: getting started," Claude saves it to memory. The map, meaning the picture of where the organization keeps everything, gets stored after two steps are done: the operations lead has answered Claude's few quick rounds of questions, and she has connected the one tool Claude couldn't reach. Saving the map is what makes the setup a one-time job in that example. Weeks later, Claude handles a grant report by going directly to the right tools.